**Installing the Claude Code self-hosted runner**

*Q: Where do I download the runner for a self-hosted environment? I can't find a separate package for it.*

The runner, which executes Claude Code cloud sessions on your own infrastructure, is part of the standard `claude` binary, so installing Claude Code gives you the runner. Any standard install method works, provided the version is v2.1.224 or later. Earlier versions don't recognize the `self-hosted-runner` subcommand.

The host also needs Git 2.24 or newer. That number is a baseline: some git options used in production deployments need newer Git versions, so check the floor for each option you plan to use. Self-hosted environments are in public beta on Team and Enterprise plans.